# Response objects for chats in the Compliance API

Anthropic's Compliance API defines one object for listing Claude chats and another for deleting a chat. They are named `ChatListResponse` and `ChatDeleteResponse`.

`ChatListResponse` holds the chat metadata used for listing chats, without messages. The List chats endpoint, `GET /v1/compliance/apps/chats`, likewise deals in metadata, with filtering capabilities meant for targeted compliance review. Its ordering rule has two parts. Results are first sorted by the `order_by` key in ascending time, so earlier chats precede later ones. Any ties are then broken by id.

`ChatDeleteResponse` is the response for deleting a Claude chat. Written as JSON, with a placeholder standing in for the real ID, it has this shape:

```json
{
  "type": "claude_chat_deleted",
  "claude_chat_id": "<deleted chat ID>",
  "id": "<deleted chat ID>"
}
```

The `type` field serves as confirmation of the deletion. It is optional, it is a constant string, and it defaults to `claude_chat_deleted`. The string in `claude_chat_id` identifies which Claude chat was deleted.

The placeholder appears twice in the example because `id` always repeats the value of `claude_chat_id`. That `id` field is deprecated, and `claude_chat_id` is the one to use instead.